**Pairing session transcript: a progress indicator that never stops in a Claude Managed Agents chat app**

*Noor and Tomas are looking at a web client whose "working…" indicator keeps spinning after certain prompts.*

**Noor:** The user sends a message, nothing useful comes back, and our interface waits forever. Is the agent stuck?

**Tomas:** It may have stopped already. In Claude Managed Agents, a refusal ends the turn in progress, and the session goes idle. If we only clear the indicator when we get an answer, we miss that ending.

**Noor:** Where would we hear about it?

**Tomas:** On the `session.status_idle` event. That event reports a refused turn, so our handler has to listen for it.

**Noor:** Then I'll check whether `stop_reason.type` equals `refusal` and show a notice.

**Tomas:** That catches only some of them. A turn can have another value in `stop_reason.type` and still be refused. When `stop_details.type` is `refusal`, we treat it as a refusal whatever the first field says.

**Noor:** Could I read `stop_details.type` alone, then?

**Tomas:** That has two problems. Every turn that wasn't refused has `stop_details: null`, so reading `.type` on it throws during ordinary traffic. And a `null` isn't proof of a clean turn, because `stop_reason.type` can be the only sign.

**Noor:** So it's both fields, with a guard. In JavaScript, given the parsed idle event:

```javascript
function wasRefused(idleEvent) {
  return (
    idleEvent.stop_reason?.type === "refusal" ||
    idleEvent.stop_details?.type === "refusal"
  );
}
```

**Tomas:** Yes. The `?.` after `stop_details` handles the `null`. Clear the indicator in that handler, and show the notice when the function returns `true`.